**Q: New to MCP here. My server shows as connected in Claude Code, but I can't tell whether it offers Claude anything. Where do I look?**

Run the `/mcp` command. Claude Code 2.1.128, released May 4, 2026, made `/mcp` show the tool count for each connected MCP (Model Context Protocol) server. The same change flagged servers that connected with 0 tools. Being connected and providing tools are separate things, so check the number next to your server's name: a zero means the connection succeeded but the server brought no tools with it. You need version 2.1.128 or later to see the count and the flag.